**Q: I need to redo the Sentry authorization for Anthropic's Sentry triage quickstart, but when I re-run the setup script it just skips the browser step. How do I get the consent screen back?**

Archive the existing credential first. `setup.sh` lists the credentials in the Managed Agents vault and skips OAuth if one already matches the MCP URL. Archived credentials are not listed, so archiving makes the script start the grant again:

```bash
ant beta:vaults:credentials list --vault-id <vault-id>
ant beta:vaults:credentials archive --vault-id <vault-id> --credential-id <credential-id>
./agents/setup.sh
```

Approve the request in the browser when it opens. You can find the vault ID in `claude-lock.json`, under the entry `./vaults/sentry-triage.yaml`.